Why would plugins in an organization marketplace be `not_available` organization-wide when no one chose that value? It is what the Claude Enterprise Plugins API uses when the marketplace's default was never set, and every plugin without its own setting takes the default. Personal marketplaces show `null` in the same field. On the `plugin_marketplace` object, that field is `default_installation_preference`.